`browser-intake-us5-datadoghq.com` receives Anthropic error-report uploads, on port 443, from a Claude Code self-hosted environment. The uploads are sent only when error reporting is enabled for the session's account. Either of two environment variables suppresses them: `DISABLE_ERROR_REPORTING=1` or `DISABLE_TELEMETRY=1`. Self-hosted environments run cloud sessions on runners in your own network and are in public beta on Team and Enterprise plans.